# How to show pull request checks under the Claude Code prompt

A Claude Code mod can poll a pull request once a minute and keep the result in view. These steps use JavaScript and the mods API object `$` that every hook receives.

**1. Start a timer in `session.start`.** A hook handles one event and its execution time is limited, so a repeating check needs a timer. `$.clock.every` repeats, and `$.clock.after` fires once: `$.clock.after(5000, fn)` calls `fn` five seconds from now. They replace `setInterval` and `setTimeout`, take the milliseconds first, and return a timer with `cancel()`. `await $.clock.now()` reads the time in milliseconds.

**2. Run the command and publish a summary.** Write `summarize` yourself to reduce the JSON output to a few words.

```javascript
on('session.start', async ($, e, next) => {
  $.clock.every(60_000, async () => {
    const status = await $.process.run(['gh', 'pr', 'checks', '--json', 'state'])
    $.ui.status('checks: ' + summarize(status.stdout))
  })
  return next(e)
})
```

**3. Return without waiting.** The session then starts right away, and the first line appears a minute later.

**4. Check the display.** `$.ui.status` writes one line under the prompt that stays until you change it, as in `⚠ my-mod: checks: 3 passing`. For a message that fades after a few seconds, use `$.ui.toast(text)`, which is a top-right box in fullscreen rendering and a right-hand line under the prompt in the classic renderer. For a dim transcript line that Claude doesn't read, use `$.ui.log(text)`. Both carry the mod's name. The VS Code extension puts status lines and toasts above the prompt box, and log lines in the conversation.

**5. Know the failure mode.** The callback runs outside any event, so it continues between turns without starting one. An error it throws goes to the debug log, and the timer fires again at the next interval.